MCP tunnels on Claude Platform let Claude Managed Agents and the Messages API call private Model Context Protocol (MCP) servers. The feature is in research preview on the Claude API, and its beta header is `mcp-client-2026-11-21`. MCP tunnels are not eligible for zero data retention (ZDR).